A theater's box office developer had two problems in late October 2024. Her booking assistant needed to hold seats strictly one action at a time, and the venue's seating software was a desktop program with no programmatic interface.

Two Claude API additions from that month matched them. On October 3, 2024, Anthropic added a way to disable parallel tool use, which means more than one tool call at once. Setting `disable_parallel_tool_use: true` in the request's `tool_choice` field ensures that Claude uses at most one tool. That covered the seat holds.

On October 22, 2024, Anthropic-defined computer use tools arrived in the API for use with the new Claude Sonnet 3.5, the upgrade released that same day. Those tools were the option to explore for the desktop seating program, and they were tied to that upgraded model.